# Change review: porting a service to Claude Platform on AWS

A developer proposes moving a TypeScript service from the first-party Claude API to Claude Platform on AWS, the Anthropic-operated platform billed through AWS Marketplace. The pull request description reads:

```text
- Base URL: aws-external-anthropic.{region}.api.aws
- Keep the API key from our first-party organization
- No header changes
- Rewrite request builders and response parsers
- Send all production traffic on merge
```

**Base URL: approved.** The address is one of three things that change, alongside the authentication method and a workspace header.

**API key: change required.** Keys from a first-party organization don't carry over, and the same is true of its workspaces and Claude Console settings. Use AWS credentials, or generate an API key in the AWS Console. The Claude Console is not where keys for this platform come from. The Anthropic SDK has a separate client class for the platform, which in TypeScript is `AnthropicAws`, in beta.

**Headers: change required.** Inference and resource requests use the `anthropic-workspace-id` header. Create a workspace in the new organization first so that there is an ID to send.

**Rewrite: remove it.** Claude Platform on AWS serves the Claude API at `/v1/{endpoint}`, so request and response shapes match the first-party API. Some platform features do differ, so check the features that the service depends on.

**Traffic plan: hold.** A new Claude Platform on AWS organization begins on the Start rate limit tier. Compare those limits with production load before shifting traffic, and request higher limits in the Claude Console if they fall short.